**Reporting a compaction result as true or false in C#**

A boolean is all that a program should print about compaction, the beta context-management feature of the Claude API. Printing the compacted content itself is unsafe, as secrets can be inside it, and that applies to screens and log files alike. The boolean comes from a null check: a missing value means that compaction failed. In the Anthropic C# SDK, the block is found among the response's `BetaContentBlock` items with `TryPickCompaction`, and the property to check is `BetaCompactionBlock.Content`.

```csharp
foreach (BetaContentBlock block in resp.Content)
{
    if (block.TryPickCompaction(out BetaCompactionBlock? compaction))
    {
        bool succeeded = compaction.Content is not null;
        Console.WriteLine(succeeded);
    }
}
```